A platform engineer is drawing a diagram of how Claude Code decides whether a shell command may run unattended. He assumed the client always sends a separate request to a second model, and he wants to know who really makes the decision.

In auto mode, where a classifier reviews actions instead of a person, Claude Code has another route called server-side classifier review. Claude Code asks the server to check the actions that are sent for review, and that check travels as part of the session's model requests. It takes the place of Claude Code sending classifier requests of its own.

Where the server reviews the actions, its verdicts decide them. Whether a session asks depends on its connection type and Claude Code version. He can run `/status` to see whether `Auto mode server` shows as `Enabled`.